**I think someone else is in my Claude account, and now I can't sign in myself, so I can't reach the setting that logs out every device. Who do I talk to?**

Contact the Support team. Logging out of all active sessions requires signing in at claude.ai and going to Settings > Account, so if you're unable to sign in, Support is the route to take. Open any Claude Help Center page and click the message icon in the bottom right. The Help Center article "How to get support" (support.claude.com/en/articles/9015913) has additional information on reaching the team.